In the Claude Code terminal, `ultrathink` is displayed in rainbow colors only in places where it is able to raise a turn to xhigh effort. Three cases leave it without the rainbow coloring: when the word is quoted, when it forms part of a file path, and when a lower effort limit holds it back.